`output_config` is the argument of `client.messages.create` that carries effort in the Claude API Python SDK. The `effort` key goes there and not inside `thinking`, which holds the thinking type and display setting. Its levels are `low`, `medium`, `high`, `xhigh` and `max`.

```python
response = client.messages.create(
    model="claude-opus-5-6",
    max_tokens=16000,
    thinking={"type": "adaptive", "display": "summarized"},
    output_config={"effort": "high"},
    messages=[{"role": "user", "content": "What is 27 * 453?"}],
)
```